**I saw `anthropic_beta_claude_tag_bundle_target` and figured it creates a Bundle. Does it?**

No, it only attaches one. A Bundle target links a Bundle to a Slack channel or workspace. The Anthropic Terraform provider has no resource that creates a Bundle and none that connects a Slack workspace; you can do both in claude.ai.

The provider's Claude Tag resources number three:

| Resource | Manages |
| --- | --- |
| `anthropic_beta_claude_tag_slack_channel` | A channel's setup, settings and removal |
| `anthropic_beta_claude_tag_slack_workspace` | A Slack workspace's settings |
| `anthropic_beta_claude_tag_bundle_target` | A Bundle's attachment to a channel or workspace |

The underlying Claude Tag API is in beta and open to Claude Enterprise organizations only.